A developer is building a chat assistant for a cooking site that looks up seasonal ingredients online. Text appears word by word, then stops for a moment, and the front end shows a "connection lost" banner before the answer continues. The developer suspects a network fault.

The gap is expected. When a Claude Messages API request that includes the web search tool is streamed, the stream pauses while the search runs. The web search tool gives Claude access to real-time web content, and its search events arrive inside the same stream as the text, so no second channel has to be watched.

The front end can use those events. A `content_block_start` event for a `server_tool_use` block named `web_search` marks the search call, and that is a good moment to show "Searching the web". The arrival of a `web_search_tool_result` block means that the pause is over.